**The `400` error for environment variable credentials**

On a self-hosted Claude Managed Agents server, a `400` error is the response to a request that breaks one of the server's own rules for environment variable credentials. These are credentials that leave only a placeholder in the sandbox while the egress gateway supplies the real secret. The error names the offending field. Two of the rules, though not the whole set, concern `networking`, whose type must be `limited`, and `injection_location`, which must be `{"header": true}`.